Cleaning up hidden files inside a directory like `/mnt/memory/user-preferences/` can break memory for a self-hosted Claude Managed Agents session (beta). The worker relies on one small file to tie each directory to its memory store. Delete or change that file while the directory still holds content, and the directory is skipped during sync and not removed when the worker is done with the session. The file to leave alone is named `.anthropic-memory-store`.